At an online-course marketplace, one administrator creates workspaces and adds members by running Terraform on her own laptop. The team wants an automated job to take over so that changes no longer wait for her.

For organization resources on the Claude API, the beta Anthropic Terraform provider needs an organization-level credential, and a pipeline gets one through Workload Identity Federation. Two conditions apply. The federation rule must carry the `org:admin` scope, and it must target a service account whose `organization_role` is `admin`.

Only the Claude Console can create a rule with that scope, so this step is done there and not through the provider's `anthropic_federation_rule` resource. The job then authenticates with a federation profile, selected by setting `ANTHROPIC_PROFILE`.